How requests are built determines which rule a cached, resumable turn follows on Claude Models on Google Cloud (Google managed). A team working in the Python, Go, Java, or PHP SDK picks a single `max_tokens` value and holds it for the entire turn. Anyone else arranges the body so that `resumption`, along with any other top-level field that varies across the turn, appears after `messages`. These are the two ways to use prompt caching together with Resumable Messages, the beta feature enabled by the `resumption-2026-10-08` header, on that platform.